When a language is missing from Anthropic's benchmark table for Claude, that absence does not mean Claude cannot handle it, since many unbenchmarked languages work as well. The way to find out how well is to test with the languages that matter to the application. Expect variation: widely spoken languages are where Claude is strongest, while languages with a smaller digital footprint still get meaningful capability. This pattern describes multilingual support on Claude Platform, which every Claude model includes.